**Q: I set `enabled = false` in the toolset's `default_config` on my `anthropic_beta_agent`. If I delete that line, the tools go straight back to being on, right?**

Not necessarily. In the Anthropic Terraform provider's `anthropic_beta_agent` resource, `tools.agent_toolset_20260401.default_config.enabled` is a Boolean that sets whether tools are enabled and available to Claude by default. It does default to true if not specified. However, removing it from the configuration keeps the current value, so after you delete the line the setting stays false for the time being.

That retained value is not guaranteed to last either, because editing or moving the list entry can reset it. To get a definite result, write the value you want:

```terraform
default_config = { enabled = true }
```